`create_file_with_content` is a tool on the Zoom Docs MCP server, described in the Zoom plugin's tool reference, that creates a Zoom Docs document from Markdown. Its verified scope is `docs:write:import`. The parameters are:

- `content` (string, required): Markdown formatted content
- `file_name` (string, optional): name of the new document
- `parent_id` (string, optional): parent file or folder ID

When `parent_id` is omitted, the document is placed under My Docs. A successful call returns `file_id` and `file_link`.